**Q: I've used the Anthropic Go SDK for a while and usually pass the parent ID first. For changing or removing a plugin's installation setting, does the plugin ID go in the string slot?**

A: It doesn't. In anthropic-sdk-go, `Update` and `Remove` on `client.Organization.Plugins.InstallationSettings` take the target as their string argument, the value that fills `{target}` in /v1/organizations/plugins/{plugin_id}/installation_settings/{target}. Both methods use that path. `Update` sends POST with `anthropic.OrganizationPluginInstallationSettingUpdateParams` and returns `*anthropic.PluginInstallationSetting`. `Remove` sends DELETE with `anthropic.OrganizationPluginInstallationSettingRemoveParams` and returns `*anthropic.DeletedPluginInstallationSetting`. The deleting method is named `Remove` here, not `Delete`.

```go
// updateParams: anthropic.OrganizationPluginInstallationSettingUpdateParams
// removeParams: anthropic.OrganizationPluginInstallationSettingRemoveParams
s, err := client.Organization.Plugins.InstallationSettings.Update(ctx, target, updateParams)

d, err := client.Organization.Plugins.InstallationSettings.Remove(ctx, target, removeParams)
```